Mechanics at a chain of repair garages query thick service manuals through an assistant built on Claude Sonnet 4.6. The developer wants to load several manuals at once, get long step-by-step procedures back, and have the model reason through tricky faults, but isn't sure that this older model can do so.

Claude Sonnet 4.6 is a previous-generation Sonnet with a 1M context window (the input that a request can hold) and 128K max output tokens. For reasoning before the answer, it supports adaptive thinking, which is the recommended mode:

```
thinking: {type: "adaptive"}
```

The Models API confirms live values; in the Python SDK, a model object exposes `max_input_tokens`, `max_tokens` and `capabilities.thinking.types.adaptive.supported` (`capabilities` can be `None`). The current Sonnet is Claude Sonnet 5.6 (`claude-sonnet-5-6`), which also has 1M context and 128K max output.